**Q: My school uses a different AI tool, not Claude. I assume that rules me out of Anthropic's AI fluency course for teachers?**

It doesn't. The Claude Academy course "AI Fluency for pK–12 educators" recommends that you have access to an AI tool for hands-on practice, and any AI tool will work. The examples in the course use Claude.ai, but you can practice in the tool your school already provides. The skills you practice come from the 4D Framework of AI Fluency: Delegation, Description, Discernment and Diligence.